A hospital network's IT lead, Dana, wanted her engineers to hand Claude a running list of tasks and have it run them as parallel sessions. That is Projects in Claude Code, a public beta in which Claude coordinates threads from one conversation. Her organization already had HIPAA enabled, and that rules it out.

Projects aren't available to some organizations. The list includes those with HIPAA enabled, Zero Data Retention, customer-managed encryption keys (CMEK), or some custom data retention settings. When the retention setting is the blocker, turning on **Project coordinator** at **Organization settings > Projects** shows "Projects isn't available for organizations with a custom data retention period". A Team or Enterprise Owner should check these requirements before starting to turn Projects on.